**An unchecked `malloc` and a parser that silently ignores the rest of the file: are those treated as major findings in the canary sample?**

Both are rated low in the refined threat model shown in the Claude Cookbook recipe "The vulnerability detection agent" (April 22, 2026, `claude-opus-4-7`, Python Claude Agent SDK).

T4 is the unchecked `malloc` return in `parse_alpha` and `parse_charlie` (`canary.c:8, 22`). Under memory pressure it causes only a NULL-dereference crash of a user-invoked CLI, which the document calls an annoyance, not a compromise.

T7 is silent truncation: the demo program `canary` reads only the first 4096 bytes. It is low on its own and becomes relevant if a scanner is put in front of the program, as in a "scan then open" pipeline.